# Troubleshooting: Claude Code auto mode denies a tool call that a hook touched

**Symptom.** A mod is loaded in Claude Code and its hooks run. While the session is in auto mode, a tool call is denied with this reason:

```text
a hook changed this call's input after the model wrote it
```

**Cause.** Auto mode has a server-side classifier review the tool call. A hook rewrote the call's input after that review, so the review doesn't cover what would actually run. Three kinds of hook can be responsible: a mod's `tool.call` hook, a mod's `turn.step` hook, or a `PreToolUse` hook defined in settings. The message doesn't identify which one did it.

**What happens next.** The denial tells Claude to issue the call one more time, as recorded. A second denial shows that the hook alters the input on every attempt. You then have two ways forward:

* Turn off the mod or the hook that changes the input.
* Leave auto mode and approve the call yourself.

**A different wording in some sessions.** Some interactive terminal sessions and VS Code sessions report the same denial as:

```text
a hook changed this call's input after auto mode reviewed it
```

The retry behaves differently there. The repeated call includes the mod's first change, and a `tool.call` hook still runs on it, but any further change is dropped. Your mod can stay as it is unless Claude says in its reply that auto mode couldn't check the call.